A data engineer learns best by extending working code, and he wants to practice the Model Context Protocol (MCP) without assembling a project from nothing.

The Claude Academy course "Introduction to Model Context Protocol" builds its lessons on a starter project: a command-line chatbot that contains both an MCP client and an MCP server. He downloads `cli_project.zip` from the lesson on defining tools, extracts it, and opens the folder in his editor. He then adds his Anthropic API key to the `.env` file and installs the dependencies with uv, the recommended option, or with pip. The server code is in `mcp_server.py`.

The project uses version 1 of the MCP Python SDK, and its setup installs that version. A project that he sets up himself needs `"mcp[cli]<2"`, since version 2 renamed `FastMCP` to `MCPServer`. A finished copy, `cli_project_COMPLETE.zip`, lets him check his work.